`user.tool_confirmation` is the event that an Allow or Deny click becomes in Anthropic's assistant-ui Managed Agents quickstart:

```json
{ "type": "user.tool_confirmation", "tool_use_id": "sevt_...", "result": "deny",
  "deny_message": "Not on this box." }
```

The `tool_use_id` is the event id of the tool-use. According to the quickstart's README, a denial reaches the agent as the tool's result, so it adjusts instead of retrying. Confirmations are batched into one send, because racing sends can be rejected mid-resume.